Copying the host's entire environment into each container looked like the quickest way to get a bakery chain's shift-planning agent running. The developer assumed that only the worker process would look at those values.

In a self-hosted sandbox for Claude Managed Agents (beta), the agent's commands can read the worker's environment variables, so whatever is passed in should be kept to a short list. The variable that must stay out is `ANTHROPIC_ENVIRONMENT_KEY`: the environment key gives access to every session in the environment, far beyond the one that the container serves.

A spawn script names its variables one by one instead:

```bash
exec docker run --rm \
  -e ANTHROPIC_SESSION_ID -e ANTHROPIC_WORK_ID \
  -e ANTHROPIC_ENVIRONMENT_ID -e ANTHROPIC_BASE_URL \
  -e ANTHROPIC_WORK_SECRET \
  -v "/host/outputs/$ANTHROPIC_SESSION_ID":/workspace \
  your-image
```

The key stays on the host with the poller, and the worker authenticates with `ANTHROPIC_WORK_SECRET`, the work item's per-session secret.